**Counting Claude Academy sign-ups by month**

A chart of monthly course sign-ups needs the date each member first enrolled. Courses that members began on Skilljar, the former course site, keep Skilljar's date, so they fall in the month of the original enrollment there. The Admin API endpoint `GET /v1/organizations/academy/enrollments` reports this first-enrollment time, in UTC, in the `created_at` field of each Claude Academy enrollment.